If an approach can fail without ending the project because alternatives remain, and the scientist feels energized by a focused challenge, the project is probably bounded about right. Add a single clearly fixed choice with a sound reason and several paths inside it, and the project shows all four traits that the Parameter Fixation Strategy skill in Anthropic's bio-research plugin uses to describe a well-constrained project.